Choosing a microphone or speaker in the Zoom Video SDK for Windows relies on two pairs of calls: `getMicList()` and `getSpeakerList()` enumerate the devices, and `selectMic(deviceId, name)` and `selectSpeaker(deviceId, name)` select them. Silencing a participant is done with `muteAudio(user)` and reversed with `unmuteAudio(user)`. The audio connection itself opens with `startAudio()` and closes with `stopAudio()`. The Zoom plugin's Windows API reference groups these eight methods under `IZoomVideoSDKAudioHelper`.

```
getMicList()                  → IVideoSDKVector<IZoomVideoSDKMicDevice*>*
getSpeakerList()              → IVideoSDKVector<IZoomVideoSDKSpeakerDevice*>*
selectSpeaker(deviceId, name) → ZoomVideoSDKErrors
unmuteAudio(user)             → ZoomVideoSDKErrors
stopAudio()                   → ZoomVideoSDKErrors
```